**A hard step in the middle of a fast response**

Your application uses a faster model, and now and then that model hits a step where input from a higher-intelligence model would help. You could build the handoff yourself, but the Claude API offers a server tool, run by Anthropic with no handler code on your side, that lets the faster executor model consult a higher-intelligence advisor model during generation. Its name is the advisor tool.